Installs and revenue estimates, top charts, keyword research, user reviews and ad data are the kinds of app-market information that one Claude marketplace plugin says it makes readable to Claude. Finding apps is also part of what the listing offers, and the two stores covered are the App Store and Google Play. The plugin whose listing makes these claims is ASOSpy.